Imagine a Java web handler that receives a PDF as a stream and wants it stored in the Claude Files API. No file path exists for that content, and none is needed. The Claude Java SDK lets the builder from `FileUploadParams.builder()` take the stream through `.file(InputStream)`, or a byte array through `.file(byte[])`, in place of `.file(Paths.get("/path/to/doc.pdf"))`. The header-free call below requires SDK 2.56.0 or later.

```java
// incoming is an InputStream
FileMetadata meta = client.files().upload(
    FileUploadParams.builder()
        .file(incoming)
        .build());
```